A hobbyist building a recipe-planning agent wants to test against a tool server on the loopback address before deploying. He knows that the proxy must be told to permit it, but is unsure where the setting lives and what shape it takes.

For MCP tunnels on Claude Platform, in research preview, the allowed upstream ranges go in `config/mcp-proxy.yaml`. They form a YAML list of CIDRs under `allowed_ips`, nested inside `upstream`:

```yaml
upstream:
  allowed_ips:
    - 10.0.0.0/8
    - 172.16.0.0/12
    - 192.168.0.0/16
    - 127.0.0.0/8       # loopback, for local testing only
```

The first three entries are the RFC1918 private ranges that the proxy allows by default. They are repeated because setting `allowed_ips` replaces the default list. The fourth entry, `127.0.0.0/8`, admits loopback addresses and is meant for local testing only, so he should remove it when the agent leaves his test setup.